**"Claude Code isn't available on your account"**

"Claude Code isn't available on your account" is a message that can appear while you set up Claude Code cloud sessions. It means your seat in the selected organization doesn't include Claude Code. If you belong to another organization, click **Switch organization** on that page. Otherwise, ask an Owner of the organization to assign you a seat that includes Claude Code.